For simpler setup when receiving Zoom events on a server, the Zoom plugin's comparison favors the option that needs just an endpoint URL, which is webhooks. The other option requires Server-to-Server (S2S) OAuth and is therefore rated as more complex to set up. That option is Zoom WebSockets, covered as Pattern 2 in the plugin's guide on retrieving meeting details and subscribing to events.